Notra, the Claude Marketplace plugin for tracking AI search visibility, includes tools for brand identities and for posts in its listing. The brand identity tools generate, get and delete, while the post tools create, generate and delete:

```
generate_brand_identity
get_brand_identity
delete_brand_identity
create_post
generate_post
delete_post
```